**Interview practice: does this Claude model "support thinking"?**

*Interviewer:* A teammate says Claude Opus 4.8 supports thinking. How do you verify that?

*Candidate:* I ask the Claude Models API, which returns live capability data. A cached table is not what I would rely on. For Claude Opus 4.8 the thinking part of the record is:

```json
"thinking": {"supported": true, "types": {"enabled": {"supported": false}, "adaptive": {"supported": true}}}
```

*Interviewer:* So the teammate is right?

*Candidate:* Yes, with a qualification. The outer flag is `true`, but `types` splits thinking in two. Claude Opus 4.8 supports the `adaptive` type and does not support the `enabled` type. Code that reads only the outer flag would miss that.

*Interviewer:* Write the check with the Python SDK.

```python
m = client.models.retrieve("claude-opus-4-8")
adaptive = False
if caps := m.capabilities:
    adaptive = caps.thinking.types.adaptive.supported
```

*Candidate:* The `if` is there because `capabilities` may be `None`, so I read the nested flag only inside that block.

*Interviewer:* From the same object, tell me how much text the model takes in and how much it can produce.

*Candidate:* `m.max_input_tokens` is the context window and `m.max_tokens` is the maximum output. Both are integers. For `claude-opus-4-8` they are 1000000 and 128000.

*Interviewer:* Last one. The teammate now asks which models offer adaptive thinking at all.

*Candidate:* Then I use `client.models.list()` instead of retrieving one ID, and I test each model's `capabilities`. The same approach answers the question for effort or structured outputs.